**Is "limit" a page size or a maximum in Anthropic's Admin API? I've seen it described both ways.**

Both descriptions are right, because the meaning depends on the client you use for the Admin API (the organization-management endpoints under `/v1/organizations/*`).

- **Python SDK:** in `client.beta.organization.users.list(limit=10)`, the value is the page size. The iterator keeps fetching pages, so a loop over it is not stopped at ten members.
- **curl:** `GET /v1/organizations/users?limit=10` returns one page per request, and getting more takes cursor pagination on your side.
- **`ant` CLI:** on the member, invite, workspace, workspace-member and API-key lists, `--limit` caps the results, so `ant beta:organization:users list --limit 10` prints at most ten members.

When you move a script between these clients, recheck what the number does in its new home.